**Reviewing a PR that adds a budget to our Claude Managed Agents sessions. Are there other budget types or currencies we should make configurable?**

Each of those fields has one valid value, so there is nothing to choose between. In Claude Managed Agents (beta), a session budget's `type` is always `limit`, and `USD` is the only currency currently supported. The object should look like this:

```json
{
  "type": "limit",
  "max_list_cost": {"amount": "125", "currency": "USD"}
}
```

The setting worth exposing is `amount`. It sits inside `max_list_cost` next to `currency` and is a whole number of US cents written as a string, which makes the example above a $1.25 cap. Confirm in the review that the PR converts dollars to cents.